# Worked Example: A Four-Phase Review Command

The plugin-dev plugin's command-development skill (repository anthropics/claude-plugins-official) includes a multi-component workflow pattern, in which one Claude Code slash command combines agents, skills and scripts. Its example is a review command:

```markdown
---
description: Comprehensive review workflow
argument-hint: [file]
allowed-tools: Bash(node:*), Read
---

Target: @$1

Phase 1 - Static Analysis:
!`node ${CLAUDE_PLUGIN_ROOT}/scripts/lint.js $1`

Phase 2 - Deep Review:
Launch code-reviewer agent for detailed analysis.

Phase 3 - Standards Check:
Use coding-standards skill for validation.

Phase 4 - Report:
Template: @${CLAUDE_PLUGIN_ROOT}/templates/review.md

Compile findings into report following template.
```

In this file `$1` is the first argument, `@` references a file, an exclamation mark before backticks runs bash, and `${CLAUDE_PLUGIN_ROOT}` resolves to the plugin's absolute path. The frontmatter allows `Bash(node:*)` and `Read`.

Phase 1 runs the plugin's `lint.js` script on the target for static analysis. Phase 2 hands the detailed analysis to the code-reviewer agent.

Phase 3 shows how a command draws on a plugin skill for specialized knowledge: mentioning the name, here coding-standards, triggers the invocation. That skill has to be present in `plugin/skills/`. The command-development skill also advises that a command state the purpose of any skill it uses and explain what that skill provides.

Phase 4 loads the plugin's `templates/review.md` file and has the findings compiled into a report that follows it.

The command-development skill recommends this design for complex multi-step workflows, for work that leverages multiple plugin capabilities, for tasks that require specialized analysis, and for cases that need structured outputs.